**Code review: a Plugins API script that drops its beta header**

*Context.* The Plugins API lets Claude Enterprise organizations inventory their plugins, publish new versions from their own pipelines, and control who can use each plugin. This pull request removes the `ce-plugins-2026-09-01` beta header from a Python inventory script that sends raw HTTP requests. It leaves this check unchanged:

```python
if plugin["content_scan"]["reason"] == "credential-exposure":
    flag(plugin)
```

**Comment 1: removing the header is allowed.** The Plugins API left beta on December 14, 2026 and stopped requiring it. A request that omits it must carry a valid `anthropic-version` header, so please confirm the script sends one.

**Comment 2: the comparison will stop matching.** Without the beta header, `content_scan.reason` values use underscores, so the response says `credential_exposure`. SDK and `ant` CLI releases that send the header get hyphens. Accepting both spellings of this value keeps the check working either way:

```python
if plugin["content_scan"]["reason"] in ("credential_exposure", "credential-exposure"):
    flag(plugin)
```

Look through all other code that compares these values before upgrading an SDK or `ant`.

**Comment 3: a similar quiet failure exists in our Terraform code.** The Anthropic Terraform provider release announced on December 15, 2026 turned some arguments and attributes into objects. Setting one as a string stops `terraform plan`, which is easy to notice. Comparing one with a string raises no error and can lead Terraform to change, destroy, or create resources. The provider's changelog has the full list and the steps.